**Q: Once I deploy the content capture policy, every Claude Cowork session will send full content to our OpenTelemetry collector, right?**

No, the `otlpContentCapture` device policy, which turns on capture of content such as prompt text, reaches only some sessions. It applies to Cowork sessions started from Claude Desktop, whether they run on the user's computer or in the cloud.

These sessions carry metadata only, and the policy doesn't change that:

- scheduled tasks that run in the cloud
- chats that Claude moves into the cloud, in organizations where chat and Cowork are unified
- Cowork sessions started on the web or in the mobile app

OpenTelemetry monitoring for Cowork is available on Team and Enterprise plans.